**The restart path of a Resumable Messages retry**

Resumable Messages (Claude API, beta) lets a retry on another model begin a refused turn from the start. On this path, server tools can run again, even if they already ran for the model that refused. The client has three jobs. It discards the turn's earlier blocks. It removes the incomplete block from its display, since the other model never sees that block. It sends `container` just as the first request of the turn did.